A company selling a contract-review assistant has a law-firm customer that wants its data kept in its own AWS account. The developer starts sketching buckets, keys and roles by hand, unsure how many are needed.

Anthropic's Enterprise Frontier Safeguards (EFS) comes with a CloudFormation template for this. One stack creates, in the customer's AWS account, a single S3 bucket for retained data, transcripts and review files, the KMS key that encrypts it, and seven IAM roles that Anthropic assumes. The roles write, read, maintain, purge and verify retained data, write and delete transcripts, write and delete review cases, summaries and notices, and read cases and responses.

All seven roles exist in every stack, whether used or not. If the firm later changes what it keeps in the bucket, the stack needs no update. The file to run comes from the **Connect storage** dialog box in the Claude Console.